# Worked example: reading a data residency change in the Compliance API feed

An `org_data_residency_updated` activity appears in the Compliance API activity feed (GET `/v1/compliance/activities`) when an organization's inference data residency settings are updated. The illustrative excerpt below shows only the `type` and `updates` fields of such a record.

```json
{
  "type": "org_data_residency_updated",
  "updates": [
    {"type": "allowed_inference_geos",
     "previous_value": "unrestricted",
     "current_value": "global,us"},
    {"type": "default_inference_geo",
     "previous_value": "global",
     "current_value": "us"}
  ]
}
```

Start with each entry's own `type`, which names the setting that changed: `"allowed_inference_geos"`, `"default_inference_geo"` or `"unspecified"`. Then read `previous_value` and `current_value`, optional strings (or null) that hold the setting immediately before and immediately after the change.

In the first entry, the allowed geos went from the literal `unrestricted` to `global,us`. Those are the two forms that this setting takes: the word `unrestricted`, or geo codes joined by commas in one string. Here the new value splits into two codes, `global` and `us`.

The second entry concerns the default geo, whose values are a single geo code, so the default moved from `global` to `us` and there is nothing to split.

A complete record carries more than the excerpt. Like `org_creation_blocked`, `org_data_export_started` and other organization-level activities, it includes an `actor` (for example an APIActor, UserActor or UnauthenticatedUserActor) and the optional `id`, `created_at`, `organization_id` and `organization_uuid` fields. The top-level `type` and the `updates` array are optional too.